**Glossary of fields and limits that Claude Desktop v20.24353.0 changed**

All entries describe existing managed configuration keys of Claude Desktop as changed in release v20.24353.0 (2027-01-05).

**`bootstrapUrl`.** The key for bootstrap remote configuration. On a device that also sets its own inference connection, the release made sessions wait for the server once the server had named a different connection.

**`displayName`.** A new field on `managedMcpServers` entries, which describe the MCP (Model Context Protocol) servers that an administrator deploys. It holds the name shown to users.

**`replacesBuiltinTools.WebSearch`.** A `managedMcpServers` field whose value names the server's own tool that runs Claude's web search.

**`sha`.** What a plugin from another repository needs in order to stay on a version. Turning off a marketplace's syncing doesn't hold such a plugin in place.

**`skillsEnabled`.** A field for remote `managedMcpServers` entries only. When on, Claude can use the skills that the server offers. The default is off.

**Sync automatically.** A switch that the release added to Setup for `github` and `git` sources in `allowedPluginMarketplaces`. With the switch off, users stayed on the marketplace's current commit.

**`syncRef`.** The field where Setup stored the branch or tag for later updates when Sync automatically was turned off. Setup is its only reader.

**`usageTags`.** A beta setting whose limit grew to 64 tags from 16. Going past 16 has a cost on older versions, which then offer no tags and can block WSL (Windows Subsystem for Linux) sessions.